**`path_prefix` used to match part of a name when listing memories. What changed?**

*My Managed Agents code filters memories with a partial string and no trailing slash.*

The `agent-memory-2026-07-22` beta header, added on July 2, 2026, changed how this endpoint behaves:

```
GET /v1/memory_stores/{memory_store_id}/memories
```

With the header, `path_prefix` must end with `/` and matches whole path segments instead of a substring. Three other changes came with it. Results arrive in a stable, server-defined order, and `order_by` and `order` are ignored. The `depth` parameter accepts only `0`, `1`, or being omitted, and any other value returns a `400` error. Page cursors issued without the header aren't valid with it, so restart from the first page when you adopt the header.